A local-history society has scanned and transcribed decades of old newsletters, and it wants Claude to tag every article by topic. The developer's first script sends one request, waits for the reply and sends the next. Nobody needs the tags right away, and the society's budget is small.

The Message Batches API, part of the Claude API, suits this job. It takes large volumes of Messages requests, the same kind of request that would otherwise go to `POST /v1/messages`, and processes them asynchronously with a 50 percent cost reduction. The endpoint is:

```
POST /v1/messages/batches
```

Asynchronous processing means that the script submits the work as a batch and doesn't hold a live exchange for each article. For an archive with no reader waiting, that trade halves the cost of the tagging requests.